`[claude-code:unrecognized_model]` is a diagnostic line that Claude Code 2.1.233 (August 14, 2026) added to print mode. It was written to stderr whenever a request went out for a model ID that Claude Code did not recognize. Mapping that model ID with `modelOverrides` silences the line.

```
[claude-code:unrecognized_model]
```